On a machine where `admin` is the only `ant` CLI profile, there is nothing to switch back to once `org:admin` work on Anthropic's Admin API is finished. Cleanup then falls back to a full logout. Where another profile does exist, activating it is the right step, since the full logout would wipe that profile and its credential along with the admin one. The fallback command is:

```bash
env -u ANTHROPIC_BASE_URL ant auth logout --all
```